**Q: More nudges should mean better odds of a reply, right? Our Claude Sonnet 5.5 agent stays mute, and I'm tempted to keep sending them until it answers.**

**A:** Stop after two or three if the turn stays quiet. These reminders are turn-scoped system messages, a Claude API beta in which a `system` entry with `"clear_at": "next_user_message"` applies until the next user message. They are appended right after tool results, and Claude Sonnet 5.5 can interpret frequent text in that position as a prompt injection. Anthropic's Python example enforces the limit with `MAX_REMINDERS = 3` and sends a reminder only while `reminders < MAX_REMINDERS`. It also leaves five silent steps between reminders and resets the count when Claude shows the user text again.